Administrator Dmitri changed his organization's Claude Code policy so that claude.ai connectors load next to the MCP servers the company deploys. Most returned, yet two reports remain: one connector is missing on laptops, and cloud sessions on a self-hosted runner have none.

He had set `allowAllClaudeAiMcps` to `true` in managed settings, which loads the claude.ai connectors that Claude Code fetches itself alongside a deployed `managed-mcp.json`. The key has two limits that match his reports. First, `allowedMcpServers` and `deniedMcpServers`, the allowlist and denylist for MCP servers, still apply to the connectors it loads, so he should check both for the missing connector. Second, connectors delivered to a cloud session whose host carries a `managed-mcp.json`, such as a self-hosted runner, stay suppressed even with the key on. If his runner carries that file, the missing connectors there are expected.